**So my Zoom Video SDK Windows app joins fine, but I get zero captions. I'm guessing I need to hook up audio before I start transcribing?**

That guess matches one of the two causes named by the Zoom plugin's Windows Video SDK guide in the anthropics/knowledge-work-plugins repository. When no live transcription messages arrive, the guide says that either no one is speaking or audio isn't connected. Its fix is to connect audio first inside `onSessionJoin()`, the delegate callback for joining a session, and start transcription afterwards:

```cpp
void onSessionJoin() override {
    sdk->getAudioHelper()->startAudio();  // Connect audio first
    transcription->StartTranscription();
}
```

In this snippet, `transcription` points to the example's `TranscriptionManager` wrapper. If audio is already connected, confirm that someone in the session is talking.